A fleet-scheduling service has an agent whose model requests are fixed to one geography. After swapping the model for a single run, the developer finds that this setting no longer applies to the session.

In Claude Managed Agents (beta), the inference geo pin determines which geography serves model requests, and it sits in the `model` object as `inference_geo`. A `model` override in an `agent_with_overrides` object replaces that object in full for the session. Omitting `inference_geo` clears the agent's pin, so the session follows the workspace's `default_inference_geo`. Including it pins the session, as in this Python call:

```python
session = client.beta.sessions.create(
    agent={
        "type": "agent_with_overrides",
        "id": agent.id,
        "model": {"id": "claude-opus-5-6", "inference_geo": "us"},
    },
    environment_id=environment.id,
)
```

At session creation, the overridden value is validated against the workspace's `allowed_inference_geos`.